**Most portable way to send images across Claude platforms**

*Our library has to run wherever customers access Claude: direct API, AWS, Google Cloud, Microsoft Foundry. If we implement only one image source, which?*

Implement base64. Of the three source types (base64, URL and Files API `file_id`), it is the only one that every platform supporting Claude vision accepts. The block looks like this in Python:

```python
{
    "type": "image",
    "source": {
        "type": "base64",
        "media_type": "image/png",
        "data": image1_data,
    },
}
```

Here `image1_data` is the base64 string of the image, and `media_type` gives its format, PNG in this example.

Size limits still vary. Amazon Bedrock allows 5 MB per image, measured base64-encoded, and has a lower total request size. Claude Models on Google Cloud (Google managed) has a lower request size limit than the Claude API.